**Safe to drop anything that isn't `claude_projects` from project-filtered results?**

*My parser for the Compliance API remote session list assumes `project_ids[]` only yields that one `product_surface`.*

Dropping them would lose sessions. For projects in the new projects experience (Claude Enterprise), the filter returns scheduled task runs that take place in the project conversation or a thread. It can return two more kinds:

* runs of the project's scheduled tasks that have their own session, provided they started on or after November 24, 2026
* most sessions that moved in from a classic project

Sessions of these two kinds keep their own `product_surface`, the field naming the product that created them. You may see `cowork_remote`, or `null` for a run of a Claude Code scheduled task.